**"Move everything" in the Claude Design move (Team and Enterprise)**

"Move everything" moves a whole organization's projects, templates, and design systems from standalone Claude Design to Claude. On Team and Enterprise plans, it's one of three choices shown to Owners and the Primary Owner; the other two, "Choose projects" and "Move all your projects," cover only what that person owns. If an earlier move of everything left items behind, the option reads "Move what's left." An Admin can't start it. If it's missing, check your role and confirm that Claude Design and Artifacts are both on in Organization settings.